A customer support director mentions that her team has been using AI to route tickets for months and would like legal to confirm it's fine. The use-case-triage skill in Anthropic's ai-governance-legal plugin (claude-for-legal repository) treats this as a "We're already doing this" request. Claude is told to say plainly that this is retroactive triage, since the use case is already deployed. Before classifying from scratch, it searches the use case registry, the company's record of decided AI uses, for an existing entry covering the deployed version. The skill's scripted wording sets the stance: "If this is already running without an assessment, that's a gap to document, not to wave through." The normal triage then runs and yields a classification.